A `document` block with `"citations": {"enabled": True}` asks the Claude API to cite a PDF in its answer. It goes in the user message's content and carries the base64-encoded file and a title, and a `text` block with the question follows it. Citations work on all current Claude models. This Anthropic Python SDK example uses `claude-sonnet-5-5`, with `pdf_data` holding the encoded PDF string.

```python
import anthropic

client = anthropic.Anthropic(api_key=ANTHROPIC_API_KEY)
MODEL = "claude-sonnet-5-5"

response = client.messages.create(
    model=MODEL,
    max_tokens=2048,
    messages=[
        {
            "role": "user",
            "content": [
                {
                    "type": "document",
                    "source": {"type": "base64", "media_type": "application/pdf", "data": pdf_data},
                    "title": "Amazon 2023 Shareholder Letter",
                    "citations": {"enabled": True},
                },
                {
                    "type": "text",
                    "text": "What was Amazon's total revenue in 2023 and how much did it grow year-over-year?",
                },
            ],
        }
    ],
)
```